A platform engineer at a small retailer, Priya, keeps postponing one task: getting Claude Code to follow the company's API design convention without reminders. Her repo has no `CLAUDE.md` file yet, and she assumes that has to come first, along with some setup project.

She can start today. A policy skill, meaning a folder with a `SKILL.md` that says when it triggers and what Claude should do, has no required prerequisites. A `CLAUDE.md` helps, because it keeps the agent's working knowledge in the repo, but a skill does not depend on it.

What Priya does need is one policy with a named owner and a written source of truth. If the API convention has a document and a person responsible for it, she can write the skill from that document and place it at `.claude/skills/<name>/`. If nobody owns the convention, finding an owner is her first step.